A customer service coordinator at a wholesale clothing business has already worked out what went wrong with a delayed order. What she needs now is to fix it, and she wonders whether an assistant can make changes in her company's system or can only report on what it finds.

For companies on Infor M3, the Infor plugin listing on the Claude marketplace says Claude can take corrective action in the system after tracing how a purchasing or production issue affects customer and other dependent orders. The listing names four such actions. Claude can create orders, release purchase orders, confirm shipments and adjust inventory. The coordinator can compare her fix against those four: a replacement order, for example, falls under creating orders. According to the listing, actions are taken within the user's own Infor permissions.